**Name for a single execution of a managed agent?**

*Job, task, thread, run? I'm naming a table column for "one execution of the agent" and want to match the Claude Managed Agents vocabulary.*

The term is **session**. In Claude Managed Agents, every run of an agent is a session, and `sessions.create()` is the call involved in setting one up.

It helps to keep it distinct from the two things you supply beforehand. The agent config (tools, skills, model, system prompt) and the environment config (the sandbox) are reusable definitions, whereas a session is one run. Anthropic provisions a sandboxed container per session for the agent's tools, unless the environment is `self_hosted`, where your own worker executes them.